**The opening moves of an eval audit, in order**

The eval-audit-and-sweep skill, published in Anthropic's anthropics/cwc-workshops repository, guides Claude through checking an LLM evaluation suite. Its early steps can be laid out as a sequence.

**First: see whether it runs.** Before deeper auditing, the skill suggests a single end-to-end run on the cheapest model available, or a search for previous trial results. Its reason is that a surprising number of conversations about eval quality turn out to be about code that does not currently run.

**Second: open the real artifacts.** The checklist spans task design (whether the questions are right), harness design (whether the scaffolding is right), metrics hygiene (whether cost and latency are measured correctly) and grader design (whether the scoring is right). For every check, Claude inspects code, config and data, not only the README.

**Third: plan for the size of the task set.** With hundreds or thousands of items possible, reading each task inline is ruled out. The work splits into programmatic checks over everything (Tier 1), a stratified sample read closely (Tier 2) and a per-task LLM auditor (Tier 3).

**Fourth: look at two or three rows.** Storage formats differ between evals, so the Tier 1 script is coded to whatever schema those rows show.

**Fifth: run the script over every task.** It reports:
- exact- and near-duplicate rate
- label or category balance
- prompt-length and expected-answer-length distributions, when applicable
- schema validity and missing-field counts
- obviously malformed rows

These checks are cheap and exhaustive, and they catch skew, duplicates, truncation and broken rows however large the set is.